**Why is my connector's skill listed as `claude_ai_Docs:pdf` in the Claude Code terminal? I expected `Docs:pdf`.**

MCP skill names follow the pattern `<server>:<skill>`, and connector and plugin servers add a prefix to it. In the terminal, a `pdf` skill from a claude.ai connector named Docs appears as `claude_ai_Docs:pdf`. A `pdf` skill from a `docs` server that comes with the plugin `my-plugin` appears as `plugin_my-plugin_docs:pdf`.

The `<server>` part is also normalized: spaces and punctuation other than `-` become `_`, while hyphens stay, as in `my-plugin`. Skills from claude.ai connectors require Claude Code v2.1.347 or later, and MCP skills in general require v2.1.331 or later.